**Q: Zoom flagged my `duration` field as invalid, and `email` too. I assume there's one fixed maximum duration for everybody that I can hardcode as a cap?**

There isn't a single cap. According to the REST API common-errors reference in the partner-built Zoom plugin for Claude, an "Invalid field" error on `duration` means the duration is too long, and the maximum duration varies by Zoom plan. One hardcoded number won't describe every plan, so the limit that matters is the one for the plan in use.

The `email` error is a separate problem. "Invalid field" on `email` means the email format is invalid, and the reference's fix is to check the format of the address you are sending.